When his edit to a host rule bounced, a translation agency's developer tried a workaround: remove the rule and create it again with the new hosts. The removal bounced too, with the same words:

```text
the Bundle Domain is read-only
```

This is `domain_read_only`, a status `400` error from the Claude Tag API. "Bundle Domain" is the message's name for a domain entry, a rule in a Bundle that allows or blocks hosts. The API can neither update nor delete a read-only entry, which is why both of his attempts failed.

He should edit or remove the entry in claude.ai. If it isn't listed there, the next step is to ask the agency's Anthropic account team. The Claude Tag API is a beta for Claude Enterprise organizations only, and requests carry the header `anthropic-beta: experimental-claude-tag-2026-10-21`.